The Claude Enterprise Analytics API makes usage and cost data available programmatically. Anthropic said on July 2, 2026 that finance and IT teams can use it to bring Claude data into tools they already run, such as Datadog Cloud Cost Management and CloudZero, and see it alongside the rest of their cloud and AI spend. Results can be filtered by date range, team, product or model.